`usage.iterations` is the field to aggregate for cost tracking when threshold compaction (Claude Messages API beta `compact-2026-01-12`, which summarizes older context at a token trigger) is on. The top-level counters cover non-compaction iterations only. In the response below, the 180,000 input and 3,500 output tokens spent on the summary are billed but missing from the top level.

```json
{
  "usage": {
    "input_tokens": 23000,
    "output_tokens": 1000,
    "iterations": [
      { "type": "compaction", "input_tokens": 180000, "output_tokens": 3500 },
      { "type": "message", "input_tokens": 23000, "output_tokens": 1000 }
    ]
  }
}
```